After building a newsletter-curation agent with Managed Agents, an editor-turned-developer finds that it deliberates longer than simple link sorting deserves. He searches the agent's settings for a switch that makes Claude answer with no reasoning first, and finds none.

No such switch exists there. In Managed Agents, thinking is always on and can't be turned off. The setting to use instead is effort: lowering effort on the agent's model gives faster or cheaper responses, and Claude can still think about the rare hard request.

Turning off thinking belongs to the Messages API, on `/v1/messages` with `thinking`, and only select models allow it. The request sets `thinking.type` to a value that the model accepts. If the link sorting were a direct call to Claude Haiku 5.5, at `high` effort or lower, it would include this in Python:

```python
thinking={"type": "disabled"},
```

Claude Sonnet 5.5 would take `"between_tools"` instead, under the same effort limit.